# How to make every Claude Code session start with fast mode off

Fast mode makes supported models faster in Claude Code at a higher cost per token. On the Anthropic API, once a user turns it on in an interactive session, it stays on in later sessions on a supported model by default. Fable 5.2 is stricter: fast mode carries over there only if the user enabled it while using Fable 5.2. To stop the carry-over, require an opt-in per session.

1. **Add the setting** to any Claude Code settings file:

   ```json
   {
     "fastModePerSessionOptIn": true
   }
   ```

2. **Choose the scope.** For a whole organization, an Owner on a Team or Enterprise plan can deploy the key through server-managed settings. This helps control costs where users run multiple concurrent sessions.

3. **Tell users what changes.** Each session now begins at standard speed, and a user who wants fast mode runs `/fast` in that session.

4. **Warn people who work outside the terminal.** When the key comes from managed settings, `/fast on` succeeds only in an interactive terminal session. Everywhere else it is refused, including in non-interactive mode, the VS Code extension and cloud sessions, and the refusal message says that the organization has disabled fast mode.

**To undo it**, remove the setting. Claude Code keeps each user's saved fast mode preference while `fastModePerSessionOptIn` is active, so deleting the key brings back the default persistent behavior.